**Q: What's the very first thing to build when customers will apply to Anthropic for zero data retention through us?**

A: Start by creating and testing two workspaces on Claude Platform: one with zero data retention (ZDR), and one with 30-day retention. This is step 1 of the end-customer application path, and you do it once. The ZDR workspace is for eligible end customers, and on this path "eligible" means that Anthropic approved the customer. Your own opinion that a customer will qualify doesn't count, and neither does a submitted application. Until Anthropic approves a customer, send all of their requests to the models that your terms cover through the workspace with 30-day retention. If Anthropic gave you a later date for a specific model, separate that model's traffic by that date instead.